For a calendar assistant, a designer wants the event card to fill in while Claude is still composing its arguments for the scheduling tool. The developer has started closing unfinished braces by hand to make each fragment readable.

The Claude Messages API streams a `tool_use` block's `input` as `input_json_delta` deltas, each holding a partial JSON string in `partial_json`. There are established ways to rebuild the value. Code can accumulate the strings and parse the JSON when the `content_block_stop` event arrives. A library such as Pydantic can do partial JSON parsing. The SDK's streaming helpers can also take over the work.

For the live card, the helpers in the Anthropic Python and TypeScript SDKs fit best, because they expose the parsed `input` incrementally as it streams. The preview is for display; the scheduling tool should run only when the stop reason is `tool_use`.